**I want to use Anthropic's TypeScript MCP server for Managed Agents from both Claude Code and claude.ai. I assume those get different tools, since the connections are so different?**

They get the same tools. The MCP server (TypeScript) × Claude Managed Agents quickstart in anthropics/claude-quickstarts has two entrypoints that share one tool set. `src/server.ts` uses the stdio transport and serves Claude Desktop and Claude Code. `src/server-http.ts` uses Streamable HTTP and serves a claude.ai custom connector. The transport differs between the two files while the handlers stay the same, so you pick the entrypoint by client: stdio for Desktop or Code, HTTP for claude.ai.